**What does a `WorktreeCreate` hook in Claude Code get as input, and what must it output? SVN example, please.**

The hook receives JSON on stdin that contains the worktree name. It prints the path of the directory it created, and Claude Code uses that path as the session's working directory. Add this to `settings.json`:

```json
{
  "hooks": {
    "WorktreeCreate": [
      {
        "hooks": [
          {
            "type": "command",
            "command": "bash -c 'NAME=$(jq -r .name); DIR=\"$HOME/.claude/worktrees/$NAME\"; svn checkout https://svn.example.com/repo/trunk \"$DIR\" >&2 && echo \"$DIR\"'"
          }
        ]
      }
    ]
  }
}
```

Here `jq` extracts the name, `svn checkout` makes a fresh working copy with its output redirected to stderr, and `echo` prints the directory path.